**Which sections go into a postmortem written with the Engineering plugin's incident-response skill?**

The postmortem template in the incident-response skill of Anthropic's Engineering plugin opens with a header giving the date, duration, severity, authors and a status of Draft:

```markdown
## Postmortem: [Incident Title]
**Date:** [Date] | **Duration:** [X hours] | **Severity:** SEV[X]
**Authors:** [Names] | **Status:** Draft
```

Nine sections come next. Summary is 2-3 sentences in plain language. Impact lists the users affected, the duration of impact and the business impact if quantifiable. Timeline records events with times in UTC. Root Cause gives a detailed explanation of what caused the incident. The remaining sections are 5 Whys, What Went Well, What Went Poorly, Action Items and Lessons Learned.